An admin who wants an MCP server's tools to be usable in @Claude sessions needs the server attached to those sessions through an identity profile, the profile chosen to carry the integration. After attachment, the tools are available in any session to which that profile applies. The mechanism for this is the MCP connection, described in the claude-tag-troubleshoot plugin's `config-guide` skill alongside OAuth-based connections.